# Code review: a near-cap check for Claude Enterprise members

This Python SDK script is meant to flag members near their spend limit. It calls the Spend Limits API, which is open to Claude Enterprise organizations only, with an Enterprise Admin API key.

```python
effective_limits = client.beta.organization.spend_limits.effective.list(
    user_ids=["user_01AbCdEfGh", "user_01JkLmNoPq"], limit=100
)

for row in effective_limits:
    if row.period_to_date_spend / row.amount >= 0.8:
        print(f"{row.scope.user_id}: ${row.amount}")
```

**Keep:** Passing several IDs in `user_ids` fetches effective caps as a batch. Computing the ratio locally is also correct, because the API offers no server-side filter for it.

**Fix 1: types and units.** Monetary values are decimal strings, so the division fails as written. They are also in minor units, so a USD cap of `"75000"` must print as $750.

**Fix 2: unlimited members.** An `amount` of `null` means there is no cap, and no ratio exists.

**Fix 3: zero caps.** An `amount` of `"0"` means included usage only. Count that member as at-limit already, and reserve the division for positive caps.

**Fix 4: scope.** Read `scope.user_id` only after confirming that `scope.type == "user"`.

The revised loop, which assumes USD limits:

```python
from decimal import Decimal

for row in effective_limits:
    scope = row.scope
    if scope.type != "user" or row.amount is None:
        continue
    cap = Decimal(row.amount)
    if cap == 0:
        print(f"{scope.user_id}: at limit (included usage only)")
    elif Decimal(row.period_to_date_spend) / cap >= Decimal("0.8"):
        print(f"{scope.user_id}: near cap of ${cap / 100}")
```

The 80 percent threshold is an example value, and the comparison flags members who are at it as well as above it.